Kenji is a freelance copywriter whose drafts now begin with AI help. A client recently asked who answers for the work when a machine had a hand in it, and he realized that he had never thought the question through.

Taking responsibility for AI-assisted work is what the Diligence competency covers in "AI Fluency: Framework and foundations," an open online course on Claude Academy. Diligence is one of the four parts of the 4D framework, next to Delegation, Description, and Discernment. The course has learners practice it in three forms: Creation Diligence, Transparency Diligence, and Deployment Diligence. Kenji can also read a working example on the course's own page, where an AI diligence statement discloses how Claude 3.7 assisted the authors and states that the humans maintain responsibility for the content.